Which Certificate Authorities does Claude Code trust: the Mozilla set it ships with, the ones in the operating system trust store, or both? Out of the box the answer is both, written as the value `bundled,system`. The word `bundled` stands for the shipped Mozilla set and `system` for the OS store, with a comma separating the sources. The environment variable holding this list is `CLAUDE_CODE_CERT_STORE`. Besides exporting it in a shell, terminal users can set it in the `env` block of `~/.claude/settings.json`.

```bash
export CLAUDE_CODE_CERT_STORE=bundled,system
```